# Questions and answers: batches and outcome checks in the Anthropic TypeScript SDK

**How do I submit several Claude requests as one Message Batch?**

Call `create` on `client.messages.batches` with a `requests` array. Each object needs an identifier in `custom_id` and a `params` object. Nothing new has to be learned for `params`, because it is the same as in a standard Messages API call.

```typescript
import Anthropic from "@anthropic-ai/sdk";

const client = new Anthropic();

const batch = await client.messages.batches.create({
  requests: [
    {
      custom_id: "my-first-request",
      params: {
        model: "claude-opus-5-6",
        max_tokens: 1024,
        messages: [{ role: "user", content: "Hello, world" }]
      }
    },
    {
      custom_id: "my-second-request",
      params: {
        model: "claude-opus-5-6",
        max_tokens: 1024,
        messages: [{ role: "user", content: "Hi again, friend" }]
      }
    }
  ]
});
```

**When can I read the results?**

After the batch has been processed, which is indicated by `.processing_status === 'ended'`. At that point, pass the batch's ID to `results()`.

```typescript
const results = await client.messages.batches.results(batch.id);
for await (const entry of results) {
  if (entry.result.type === "succeeded") {
    console.log(entry.result.message.content);
  }
}
```

**Why are there two checks?**

They apply at different levels. `processing_status` describes the batch as a whole. `entry.result.type` describes one entry, and the loop reads `entry.result.message.content` only for a `"succeeded"` entry.

**Do the SDK's Model Context Protocol (MCP) converters also report through a status field?**

The converters in `@anthropic-ai/sdk/helpers/beta/mcp` use an exception. When given something that the Claude API can't accept, such as a resource link or an unsupported MIME type, `mcpMessages()` and `mcpResourceToContent()` throw `UnsupportedMCPValueError`. The file converter, `mcpResourceToFile()`, takes every MIME type.